**Where's the actual error behind `hook_failed`?**

*The reason tells me something failed but not what.*

The detail is in the orchestrator's log. In Claude Code self-hosted environments (public beta, Team and Enterprise plans), a `CLAUDE_RUNNER_SPAWN_REASON` of `hook_failed` points back at the previous spawn request. Search by the session's `CLAUDE_RUNNER_SESSION_UUID` and find its last `[runner:orchestrator] nack session=` or `stop: handing back session=` line before the current request.

The spawn error that the orchestrator sent follows the `reason=` value. It can continue onto the following lines, so read past the line that matched your search.

If what you find is `handing back session=`, the orchestrator was stopping and didn't run your `spawn-runner` hook, so the hook has nothing to fix. Spawn reasons need Claude Code v2.1.318 or later on the orchestrator.